**`meetingRTMSStatusUpdate`**

`meetingRTMSStatusUpdate` is a Zoom Meetings API operation that updates a participant's RTMS app status, where RTMS stands for Real-Time Media Streams. It is a `PATCH` request whose path begins with `/live_meetings/{meetingId}`. The endpoint inventory in the Zoom plugin for Claude (anthropics/knowledge-work-plugins) lists it under the Meetings tag, relative to the base URL `https://api.zoom.us/v2`.

```
PATCH /live_meetings/{meetingId}/rtms_app/status
```